After swapping in new quarterly data, a revenue operations analyst sees that her generated workbook has updated but the slides still say revenue was $3.2M with 850 customers. She assumed the later documents read the spreadsheet.

They do not. She is running the Claude Skills reporting pipeline from the Claude Cookbook notebook "Claude Skills for financial applications" (October 15, 2025, Python). There, each document is a separate call with its own prompt and a single Skill: `xlsx` for Excel, `pptx` for PowerPoint, `pdf` for PDF. The PowerPoint and PDF steps never receive the Excel output. Their figures are typed directly into their prompts, as in these lines from the PowerPoint prompt:

```
• Revenue: $3.2M (+15% QoQ)
• Customers: 850 (+8.9% QoQ)
```

To bring all three documents into agreement, she has to update the numbers in the PowerPoint and PDF prompts along with the data that feeds the Excel prompt.